An application that holds an airline's IATA or ICAO code and needs the airline's business and common names can get them from the Amadeus Travel Builder APIs, either for a single code or for a batch of codes. Within Amadeus Travel Builder, the Claude plugin from Amadeus, the component for writing that resolution code is `airline-code-lookup`.